Sam runs a university computer lab and has three wishes for Claude Code: start it with a settings file prepared for the class, keep it from attaching to whichever editor is open, and pass shell commands through the lab's own wrapper script.

Claude Code version 1.0.61 (July 25, 2025) added a control for each:

- The `--settings` flag loads settings from a JSON file.
- `CLAUDE_CODE_AUTO_CONNECT_IDE=false` disables IDE auto-connection.
- `CLAUDE_CODE_SHELL_PREFIX` wraps shell commands run by Claude Code, both those from Claude and those the user provides.

Sam can launch with the class file and auto-connection turned off:

```
CLAUDE_CODE_AUTO_CONNECT_IDE=false claude --settings class-settings.json
```

The wrapper goes in `CLAUDE_CODE_SHELL_PREFIX`. Lab machines need 1.0.61 or later for all three.